**Allow once, Allow for this session, and Always allow**

These are the allow options on a site permission card in the Browser pane of Claude Desktop's Code tab, and a card shows up to two of them.

- **Allow once** approves the page Claude is on or opening in a tab, until the tab reloads or loads another page.
- **Allow for this session** approves that site in the session for up to 24 hours. It ends sooner if you quit the app or archive the session.
- **Always allow** saves the approval for that site on your device. You can revoke it in Settings.